**Design note: a custom verifier for a parent organization's transparency logs**

*Goal.* Check the Access Transparency transparency log (beta; endpoints and response shapes can change) of every enrolled child organization with our own client, computing proofs locally from hash tiles served by the Compliance API.

*Parsing.* Tiles, entry bundles and checkpoints follow the wire formats in C2SP tlog-tiles (https://c2sp.org/tlog-tiles) and C2SP signed note (https://c2sp.org/signed-note). A checkpoint is the signed statement committing to all entries so far. We start from a tlog-tiles client that supports ECDSA note keys.

*Proofs.* The Merkle tree, inclusion proof and consistency proof algorithms come from RFC 9162. Inclusion proofs confirm that an event is in the log, and consistency proofs confirm that today's log extends a checkpoint we kept.

*Leaves.* Each event is stored as a leaf. Our rebuild step uses the JSON Canonicalization Scheme of RFC 8785, since that is the scheme the log uses for leaves.

*Access.* A thin wrapper adds the `x-api-key` and `anthropic-version` headers. We hold a single parent-organization key, so the wrapper also sends `organization_id` to select which enrolled child's log to read.

*State.* The client runs an independent verification for each child and stores that child's state separately. Nothing verified for one child carries over to another, because each has a distinct log, origin string and saved checkpoint.